Two advisors at different firms compare notes: one always looks at a whole family's money together, the other works account by account. Both approaches fit the portfolio-rebalance-review skill in Anthropic's Claude for Financial Advisors plugin, which tells Claude to "take the advisor's grain literally." A household and a single account are both valid subjects, because firms vary in whether compliance and risk tolerance are judged at household or account level. In the skill's own example, "The Harrington IRA" means that account, while "the Harringtons" means the household. Claude is not to silently widen a named account to its household or narrow a household to one account. Whichever the advisor named is what the drift denominator, the flags and the memo are about.